Spreading Pinterest content over several days and boards calls for a content calendar, and the MakeBox for Pinterest plugin for Claude can plan one. Every Pin that has been approved is scheduled with MakeBox for Pinterest. The queue can also be managed by moving items, cancelling them or reviewing results. Planning, scheduling and queue management all fall to `plan-pin-schedule`.